`settings.guest_policy` belongs to the `anthropic_beta_claude_tag_slack_workspace` resource of the Anthropic Terraform provider. It sets what Claude does in a channel while a Slack guest is in it. Its type is Attributes, not String, and it has three optional nested attributes: `allow`, `channel_only` and `restrict`. Null clears it. Clearing a stored `restrict` can let Claude answer in the workspace's channels while a guest is present.